**`RunToCompletion`: input, stopping point, results**

`RunToCompletion` is called on a runner created by `client.Beta.Messages.NewToolRunner`, the beta tool runner in the Anthropic Go SDK. It accepts a context, runs until Claude produces a final response, and yields two values: a `*BetaMessage` and an error. The error is checked before the message is read.

```go
message, err := runner.RunToCompletion(context.Background())
if err != nil {
    log.Fatal(err)
}
```

It is intended for simple one-shot usage of the runner.